**Q: How does a legal-clinic guide record skills from other plugins, and where do court rules go?**

A guide produced by `/legal-clinic:build-guide`, in the legal-clinic plugin of Anthropic's claude-for-legal repository, handles these in two places. Cross-plugin checks is a three-column table naming the skill in `plugin:skill` form, the situation in which students use it, and the supervision wrapper, meaning the supervisor oversight applied to that skill's use:

```markdown
| Skill | When students use it | Supervision wrapper |
|---|---|---|
| [plugin:skill] | [situation] | [wrapper] |
```

Local rules and jurisdiction comes next. It lists the courts, drawn from the plugin's CLAUDE.md file or added for the practice area, followed by pointers to local rules and forms specific to that practice area.